**Pasting a clipboard image into Claude Code**

The key for pasting an image into Claude Code's chat input depends on the platform. Windows and WSL use Alt+V, and the general default is Ctrl+V. WSL users have both shortcuts bound out of the box. The action that these keys trigger is called `chat:imagePaste`, and it is configured in a `Chat` block of `~/.claude/keybindings.json`.